The body of a `SKILL.md` built in Anthropic's Small Business plugin follows a template from the plugin's skill authoring reference:

```markdown
# <Skill Name>

<One or two lines on what this is for and why it matters.>

## Step 1 — <verb phrase>

<What to do. Explain why where the reason isn't obvious.>

## Step 2 — <verb phrase>

...

## What not to do

- **<The mistake>** — <why it matters>

## Reference files

- `reference/<file>.md` — <what's in it and when to read it>
```

The body stays under about 125 lines. Further detail moves into the skill's `reference/` folder, which loads only when needed, and the numbered steps match the rest of the plugin.